Aisha, an editor at a recipe publisher, had her developer halt a bulk job in which Claude was rewriting recipe introductions. Now she has two questions: how many recipes were skipped, and which ones must be resubmitted.

The Claude Message Batches API answers them in different places. The number of canceled requests in a Message Batch is in the `canceled` field of `request_counts`:

```json
"request_counts": {
  "canceled": 10,
  "errored": 30,
  "expired": 10,
  "processing": 100,
  "succeeded": 50
}
```

With these example numbers, ten requests were canceled. The count does not identify them. To learn which recipes were affected, the developer checks the individual results within the batch. The `canceled` figure can also be zero, because a cancellation may cancel nothing if the requests were non-interruptible.